**Is there another place to read the advisor's text?**

*The event stream of my Claude Managed Agents (beta) session gives me only `[{"type": "redacted"}]` for the advisor message. Feels like data loss. Maybe a different view has the real content?*

Nothing was lost, and no other view will show it. That placeholder means that your advisor model has a redacted policy, as Claude Opus 5.6 (`claude-opus-5-6`) does. The redaction applies on every client surface, while the agent reads the complete advice server-side.

Readable advice needs a plaintext advisor such as `claude-opus-4-8`, which is valid only when the agent's own model is `claude-opus-4-8` or below. Agents on Claude Opus 5 and later, Claude Sonnet 5.5 and later, Claude Fable 5.2 or 5.1, or Claude Mythos 5.2 or 5.1 can pair only with redacted advisors.